Claude Cowork, the Anthropic product to which users hand tasks, began sharing a single memory with Claude chat on August 25, 2026. Anthropic announced that day that the memory a person uses in chat had become the same memory used in Cowork. Memory here means what Claude retains about a user from one conversation to the next. With the two joined, Claude starts from what it already knows about the user wherever that person works with it.